Claude Opus was the model that David-Alexandre Jost, Chief Technology and Innovations Officer of the Epilepsy Foundation, used to write a weekly report on the behaviors seen inside Sage, the Foundation's AI epilepsy assistant. He turned to it because Sage sessions are anonymous. The Foundation does not follow people from one visit to the next, so a lot of the usual analytics are not available to it. Jost said the report let the Foundation finally analyze conversations at scale.